**Briefing: the Mobbin plugin in the Claude marketplace**

Mobbin is a plugin for AI agents with a listing in the Claude marketplace, at claude.com/marketplace/plugins/mobbin. Its subject is app screens. The listing summarizes the plugin in one sentence: "Give your AI agent 600,000+ real app screens, and the skills to use them." That sentence promises two things, a large body of screens taken from real apps and skills that let the agent put those screens to work. The figure of 600,000+ is the listing's own claim.

Two components come with the plugin. One is called the Mobbin MCP. The other is a skill for redesigning a screen, and the listing describes it on three points.

The first point is where the ideas come from. The skill works from patterns that real apps ship, meaning patterns found in released products.

The second concerns how the result looks. The redesigned screen is made in the user's own design system, so the patterns come from other apps while the design language stays the user's.

The third is what accompanies the result. According to Mobbin's listing, the skill supplies the references behind every change, which lets the user see what each alteration to the screen was based on.